Adding an `output_config` change, or one more `anthropic-beta` value, on the third request of a message thread (beta) makes the Claude Messages API reject that request. Both are fixed for the thread, and so are `context_management`, `thinking`, `tool_choice`, `model`, top-level `cache_control`, the `skills` inside `container`, and `mcp_servers` except for each server's authorization token. The rejection has status 400 and lists which fields differed, so the caller knows what moved. Its name is `thread_fingerprint_mismatch`.